With an agent, an environment and a vault of MCP credentials already created, a Java program has everything required to open a Claude Managed Agents (beta) session that authenticates to the agent's MCP servers. Their identifiers go into one parameter object in the Anthropic Java SDK:

```java
var params = SessionCreateParams.builder()
    .agent(BetaManagedAgentsAgentParams.builder().id(agent.id()).version(agent.version()).build())
    .environmentId(environment.id())
    .asyncTools(BetaManagedAgentsSessionAsyncToolsEnabledParams.builder().build())
    .addVaultId(vault.id())
    .build();
var session = client.beta().sessions().create(params);
```

Since the agent's server declaration holds no authentication, the line that brings the credentials in is `addVaultId`.